Tonality is a big part of the best collaborative partnerships, in the view of one co-founder whose product is meant to serve as an AI thought partner. For that reason he singled out Claude's tone as important to the product, which ran on Claude 3.5 Sonnet and Claude 3 Haiku. The co-founder is Stephen Chau, and the product is Cove, a visual workspace where users think alongside AI.